**Code review: a statistics helper using Claude's code execution tool (Python SDK)**

The pull request adds this call to the Claude API:

```python
client = anthropic.Anthropic()

response = client.messages.create(
    model="claude-opus-5-6",
    max_tokens=4096,
    messages=[
        {
            "role": "user",
            "content": "Use the code execution tool to calculate the mean and standard deviation of [1, 2, 3, 4, 5, 6, 7, 8, 9, 10]",
        }
    ],
    tools=[{"type": "code_execution_20250825", "name": "code_execution"}],
)

print(response.to_json())
```

**Fit of the tool: approved.** Calculation is one of the jobs code execution exists for. It lets Claude run Bash and write or edit files in a secure sandbox during the conversation, which also serves data analysis, visualizations, system commands and uploaded files if the helper grows.

**Version: approved for now.** The old helper used `code_execution_20250522`, the Python-only version, and migrating off it is sensible. `code_execution_20250825` supplies Bash and file operations and works the same across all supported models. Older versions may not remain compatible with newer models, so recheck this line whenever `model` changes, and prefer the newest version the integration supports.

**Cost claim in the description: please correct.** It says execution is free. That holds only when `web_search_20260209`, `web_fetch_20260209` or a later version of either is in the request. This call includes neither, so standard code execution pricing applies.

**Planned preflight check: change the field.** The description proposes reading `capabilities.code_execution` from the Models API. That value reports whether sandboxed code can call the request's other tools. To learn whether the model accepts the tool at all, read `capabilities.server_tools.code_execution.supported`.